**Questions and answers on Code w/ Claude 2026 San Francisco**

*What is Code w/ Claude?*
It is the developer conference of Anthropic. The edition discussed here is Code w/ Claude 2026 San Francisco.

*Was anything from the conference recorded?*
Yes. According to Anthropic, recordings were made at Code w/ Claude 2026 San Francisco, and they are "ready to replay."

*What do the recordings contain?*
Anthropic names three kinds of material: keynotes, demos, and conversations with the teams behind Claude.

*Who was the speaker for the Community general session?*
Boris Cherny of Anthropic was listed as the speaker for the session called "Community general session" at Code w/ Claude 2026 San Francisco. His is the only name in that session's speaker field.

*On what day was Boris Cherny's session scheduled, and where?*
The Community general session was set for May 7, 2026, and the city given for it is San Francisco, USA.

*What time was it due to start and end?*
It was a morning session, scheduled to begin at 09:30AM and to end at 09:45AM, which makes the slot a quarter of an hour long.

*Where does Anthropic list the session?*
The Community general session has its own page on claude.com at https://claude.com/code-with-claude/session/sf-ext-community-general-session. The city, date, time and speaker appear there, together with Anthropic's note about the replayable keynotes, demos and team conversations from the San Francisco conference.